A long data-analysis session is running on version 6 of a Claude Managed Agents agent when a developer replaces the agent's tool list with `POST /v1/agents/{id}`. The running session is not broken. The update produced version 7 and left version 6 untouched, because past versions cannot be edited. Sessions created afterward without an explicit `version` get the latest one, 7. Being able to update an agent without breaking sessions on the old version is the safe-iteration benefit of agent versioning.